**Reaching boards, donors and funders with program data**

A nonprofit wants its board to grasp results at a glance, its donors to feel inspired, and its funders to see evidence of organizational capacity. The impact stories that can do this already sit in its program statistics, but they need to be brought out in suitable formats. Claude does this by analyzing an uploaded XLSX or CSV file and producing charts, dashboards and slides. The resulting collection is called a program data visualization suite.